A `404` from Approve Connector Request in the Claude Admin API can appear even when the path is correct. This endpoint is in beta, for Claude Enterprise organizations only, and it answers exactly as if it did not exist whenever a request lacks its beta header. Each request therefore has to carry this line:

```http
anthropic-beta: ce-connectors-2026-09-16
```